**Who can link**, on the **Settings** tab of a Sign in with Claude app (beta), can restrict the app to members of your Claude Console organization. Select your organization there and save. No review by Anthropic is needed for this choice, and the app's status turns to **Active**. In this case **Active** covers the organization's members only; people outside the organization are unable to sign in.